**Q: I have a custom role with Identity & Access set to Manage. Can I do the whole role-based permissions setup for our Claude Enterprise org myself?**

You can start it, but you may not be able to finish every step. Setting up role-based permissions in Claude Enterprise requires being an Owner or Primary Owner, or holding a custom role whose Identity & Access permission is set to Manage, so you meet the entry requirement. Two tasks ask for more. Turning features on at the organization level needs the Owner role. Changing the roles of members needs User Management set to Manage. If your custom role lacks that second permission, or a feature in your plan is still off for the organization, arrange help from someone who has the required access.